A documentation manager has to convert about three hundred help articles to a new format and wonders how far each way of running Claude from Python will stretch.

The Claude Agent SDK's three approaches reach different sizes. A single agent scales to one context window. Subagents, the workers that a lead agent spawns, scale to a few delegated tasks per turn. A dynamic workflow, a JavaScript script that Claude writes and the Claude Code runtime executes, scales to dozens to hundreds of agents per run, which fits his job.

The runtime keeps up to 16 agents running concurrently (fewer on machines with limited CPU cores), queues extra work until a slot frees up, and caps a run at 1,000 agents. He needs Claude Code v2.1.154 or later, bundled in `claude-agent-sdk` 0.2.90 and later, and should plan for substantially more tokens.